The 10-minute wait in Enterprise Frontier Safeguards (EFS) setup, in beta on Claude Platform, is counted from the first new object under `slab/` or `safeguards-data/slab/` in the workspace's **Sealed Safety Data storage** bucket, which holds its encrypted prompts, responses and model reasoning. Real traffic can start after those 10 minutes; until then, send only test requests with no sensitive data. If another workspace already sends data to the bucket, ask your Anthropic account team before sending real traffic.